Take an agent that has an advisor and whose `model` object sets `speed: "fast"`. Moving it to Claude Fable 5.2 takes three edits: change the agent's model, delete `speed: "fast"`, and update the advisor's separate `model` value to `claude-fable-5-2` or `claude-mythos-5-2`, the only advisors that a Claude Fable 5.2 executor accepts. The same edits apply when the target is Claude Mythos 5.2. Messages API migration guidance doesn't cover this job; follow the Claude Managed Agents steps for moving an agent to a new model.